Someone setting up Anthropic's oncall-kit from a local Claude Code session can finish Phases 0–3 there, just as from Slack, but the last phase, Phase 4 (Install), works only in the Slack channel. Two prerequisites apply: an invitation for `@Claude` to the on-call channel and every alert channel being watched, and the addition of the repo to the channel's access bundle by a Claude org Owner. A paste-ready request message, and a split between self-service steps and Owner steps, are in `TAG-SETUP.md`. These requirements are laid out in the kit's `oncall-setup` skill.